**Q: How do I launch a breakout I just made in agent-sdk-workshop?**

Use the `./workshop breakout <name>` command. A breakout in Anthropic's agent-sdk-workshop repository is an agent for one use case, kept in its own folder under `02-breakouts/`. For one that lives in `02-breakouts/my-agent`, the command is:

```bash
./workshop breakout my-agent
```

You'll use this command in two places when adding a breakout. It goes in the "How to run" part of the breakout's README so that attendees know how to start the agent, and you run it yourself when testing, to go through your test prompts and check that the starting config works.